A teammate who checks out a committed Claude app eval and wants `report.html` has to regenerate it, and the repo doesn't contain the tool by default. The builder comes with the claude-api skill. Running any `/claude-api` command extracts it with the guides, after which `node` is pointed at the eval's artifact directory:

```bash
node "<base directory>/shared/evals/report/build-report-lite.mjs" .claude/hillclimb/<flow>/
```

Here `<base directory>` is the skill's base directory displayed at load time, and the tool is the lite report builder, `build-report-lite.mjs`.